Marcus builds internal dashboards for a consulting firm. A partner wants a monthly view of which consultants drive Claude's costs in shared Slack channels, and Marcus has found nothing in claude.ai finer than a total for each channel.

The Analytics API fits this request, provided the firm is on a Claude Enterprise plan. Enterprise organizations can pull Claude Tag channel spend per Slack user from the Analytics API, which attributes Claude's channel work to individual Slack users. The claude.ai interface shows spend per channel and not per user, so the API is where Marcus gets the person-level view. The attribution doesn't move the charge to anyone's seat: Claude Tag channel work still bills to the organization's usage balance.